**Q: Why did MCP Apps start with HTML alone?**

SEP-1865 (MCP Apps, created 2025-11-21, Final status) limited its MVP, the first minimal version, to HTML, with the content type `text/html;profile=mcp-app`. It gave five reasons. HTML is supported everywhere and well understood. Its security model is the simplest one, a standard iframe sandbox. Screenshots and previews can be generated from it, for example with html2canvas. It was enough for most of the use cases the authors had observed. And it sets a clear baseline that future extensions can build on. The SEP records the design as accepted, so the current specification is where authoritative requirements and any later changes are found.